**When your sandbox paths or domains are being ignored**

A user may configure sandbox allowRead paths or allowed domains in Claude Code and find that managed settings disregard them. From October 5, 2026, version 2.1.290 flagged that situation with a warning in /status and doctor. That release also warned about a second condition, in which a managed settings file is a link whose target sits outside the managed settings folder.